**Q: Clicked Delete on a key in the Claude Console by mistake. It still shows up when I list keys through the Admin API, so can I get it back?**

It can't be restored. Delete on the Claude Console's API keys page permanently stops a Developer API key. The entry you're seeing is expected: the Admin API's List API Keys endpoint continues to return deleted keys, marked with `status: "archived"`. Being listed doesn't mean the key is recoverable or usable.

Create a new key and deploy it wherever the old one was read. When you aren't sure a key is finished with, use Disable instead. A disabled key has the status `"inactive"` and can be re-enabled, unless **Allow creating new API keys** is turned off.